The owner of a small yoga studio asks a simple question: how much money did last month's social ads bring back? Her records show new members, but nothing says how each of them found the studio.

Attribution means tracing revenue to the campaign that produced it. The growth-pulse skill in Anthropic's small-business plugin, published in the anthropics/knowledge-work-plugins repository, tells Claude not to invent it. When a campaign's revenue can't be traced, assigning it on a guess yields a return figure that looks authoritative and is fiction. The skill's gotchas file shows the mistake this way:

```
Paid social return: 3.4x
```

That number was derived by assuming every new customer that month came from paid social. The file's concern is practical: budgets move on these numbers, so an owner like her could shift real money on the strength of an assumption.